**Sending only new messages in a multi-turn conversation (TypeScript, beta)**

Resending the whole history on every turn can be avoided when the server holds the conversation. The Anthropic TypeScript SDK offers this in beta as a message thread: requests made through it include just the messages that are new. You start one with `client.beta.messages.thread(...)`, passing whatever you would pass to `create()`, and no request is made until the first turn happens.

```ts
const thread = client.beta.messages.thread({ model: 'claude-sonnet-5-6', max_tokens: 1024 });

// the first turn sends the first request
await thread.send({ role: 'user', content: "My order #4821 hasn't arrived." });
```